**Q: Okay, I think I've got PulseAudio set up for the Zoom Video SDK on my Linux server, but I'd love a quick sanity check before I go further. What should I run?**

Three checks cover it, following the verification steps in the Zoom plugin's Linux PulseAudio guide (anthropics/knowledge-work-plugins). Confirm that PulseAudio is running, list the audio devices (sinks and sources), and print the Zoom config file:

```bash
# Check PulseAudio is running
pulseaudio --check && echo "Running" || echo "Not running"

# List audio devices
pactl list sinks short
pactl list sources short

# Test config
cat ~/.config/zoomus.conf
```

In the guide's setup, `~/.config/zoomus.conf` holds a `[General]` section with the line `system.audio.type=default`, so that is what the last command should show.